Two questions come first on a checklist that a catering company's developer is writing for swapping the credential behind an event-menu assistant. The assistant relies on an MCP tunnel in Claude Enterprise, and the credential is the tunnel's connect token. The usual replacement procedure doesn't fit every case.

**Did the token leak?** If so, follow the response for a leaked credential instead of the replacement steps. That applies to research preview tunnels too.

**Is this an existing research preview tunnel?** Look at the tunnel's page in claude.ai. A research preview tunnel shows a **Beta** badge or **Beta token**, or it has no **Connect tokens** section. In that case, read "Upgrading from research preview" before doing anything with the token.

When both answers are no, the developer asks an Owner for a new connect token and switches each install while the old token stays active.